Some earlier Claude models lack adaptive thinking, yet an application may still want them to reason before they respond. The way to get that reasoning is to attach a token budget to every request. The model then thinks against the budget first and writes its answer afterward. On Claude Platform this per-request budget mechanism is named extended thinking, a deprecated special case of thinking that is needed only where adaptive thinking is missing.